"Where will the agent data end up?" asks a platform administrator whose company already sends its monitoring data to Datadog. A product team wants to start watching its new AI agents, and he does not want to look after a second place where operational data collects. For Datadog Agent Observability, the Claude Marketplace listing answers him directly: "Everything runs in your Datadog environment, where your metrics, traces, logs, and other telemetry already live." Telemetry is the collective word for that monitoring data. So the product operates inside the customer's own Datadog environment, the same one that holds the existing metrics, traces and logs. He can tell the product team that monitoring for their agents would sit alongside the data that the company already keeps there.